**Q: Our Claude Tag access bundle works in member-only channels. Can it also cover channels that include guests, or our Slack Connect channels?**

It can, if an Owner allows it. The Claude Code 2.1.275 release (September 17, 2026) added attach conditions for access bundles in Claude Tag settings. An attach condition governs which kinds of channel a bundle applies in. With this addition, an Owner could let a bundle also apply in channels with guests or in Slack Connect channels, and not just in member-only channels.

If you are not an Owner, ask one to set the bundle's attach conditions in Claude Tag settings.